# Comparing Zoom's Four OAuth Flows by Token Behavior

The oauth skill of the partner-built Zoom plugin, in Anthropic's knowledge-work-plugins repository, covers four Zoom OAuth flows: S2S OAuth, User OAuth, Device Flow and Chatbot. All four issue an access token, the credential for API requests, that lasts 1 hour. They differ in whether they also issue a refresh token, which obtains new access tokens without user re-authorization.

| Flow | Access token | Refresh token | Strategy |
|---|---|---|---|
| S2S OAuth | 1 hour | None | Request new token before expiration |
| Chatbot | 1 hour | None | Request new token before expiration |
| User OAuth | 1 hour | ~90 days (commonly) | Use refresh token to get new access token |
| Device Flow | 1 hour | ~90 days (commonly) | Use refresh token to get new access token |

**S2S OAuth and Chatbot.** No refresh token exists in these flows, so the skill warns against trying to "refresh". An integration asks for a new access token before the current one runs out.

**User OAuth and Device Flow.** These flows pair the access token with a refresh token that commonly lasts about 90 days, a lifetime that the skill says to treat as changeable. They are also the only flows that use an authorization code, a temporary code exchanged for an access token. That code is valid for 5 minutes and for a single exchange, after which it is invalid.

Refresh token rotation matters only to the second group. According to the skill, every refresh hands back a new refresh token and invalidates the one that was just used. S2S OAuth and Chatbot integrations have no refresh token to rotate.